**Q: No secret reference checkbox on my Claude Tag connector form. Can I just type the entry id into the value field?**

Don't. Without the **Use secret references from your self-hosted agent proxy** checkbox, the Claude Tag custom connector form saves whatever you type in the value field as the secret itself. It wouldn't be treated as a pointer to your proxy's secrets file.

Check why the box is missing. It needs a self-hosted environment with an Agent Proxy key that isn't revoked or expired, and it shows when you add a credential to a bundle or replace a bundle credential's secret. It also requires permission to manage your whole organization. If you lack that permission, ask someone who has it to save the credential.